Getting a spoken briefing from your calendar and CRM ahead of a customer call, or hearing a rundown of today's email, is possible in Claude's voice mode if you are on a paid plan. Paid plans let Claude reach connected apps such as Slack, docs, calendar and email in the middle of a voice conversation. Searching the web is an older ability that voice mode had before connected apps arrived.